An infrastructure engineer keeps her container images minimal and never installed GitHub's command-line tool. Developers now want Claude to open pull requests, leave comments and check whether CI passed, and she is considering a set of hand-written scripts.

Her images run as runners in a Claude Code self-hosted environment (public beta on Team and Enterprise plans). When the image lacks the GitHub CLI, Claude Code can provide a built-in `gh` that lets Claude do all three. Some conditions apply:

* It is for runners that use Anthropic-managed git, the git proxy enabled with `--use-anthropic-git-proxy`.
* The runner image needs Claude Code v2.1.287 or later.
* It supports a single command, `gh api`, which calls GitHub's REST API.

Anthropic decides per session whether Anthropic-managed git serves `gh`, and a session that it doesn't serve has no `gh`.